Lena's accounting firm has a program built on the Agent SDK that drafts reconciliation notes. It shares a workstation with her interactive Claude Code sessions. One run fails with the structured error code `server_error`, yet the text talks about tokens, and she can't tell what went wrong.

In the Agent SDK and in Claude Code's non-interactive mode (`-p`), a login refresh that is blocked by another process reads as follows, with the code `server_error`:

```text
Failed to refresh OAuth token: another Claude Code process is refreshing it or exited mid-refresh. This is usually transient; retry in a minute, and if it persists close other Claude Code processes or sign in again
```

Her claude.ai login wasn't rejected. Another Claude Code process on the machine held the shared refresh lock or left it behind. A login that has expired and can't be refreshed carries a different code, `authentication_failed`.